**Why each project task has its own context and branch**

In a Claude Code project (public beta on Pro, Max, Ultra, Team, and Enterprise), Claude hands a piece of work to a separate session that has a context window of its own. If that session runs in the cloud, it uses a branch of its own too, and a pull request appears only if the task calls for it. Once the work is done, the session sends its report to the coordinating project conversation. These worker sessions are called threads.